Whether the product involves a real Zoom meeting decides which Zoom SDK fits a custom video interface on the web. A custom UI around an actual meeting calls for Meeting SDK Component View, whereas a custom UI for a non-meeting video session product calls for Video SDK Web. Claude is therefore directed to send custom meeting UI requests to Component View, and to avoid Video SDK unless the user explicitly builds a non-meeting session product. The Zoom plugin's `zoom-meeting-sdk-web` skill states this direction as its "Hard Routing Rule".